**`version` in both `plugin.json` and the marketplace entry**

A Claude Code plugin's `version` belongs in one place, not two. If it appears in both `plugin.json` and the plugin's entry in `marketplace.json`, Claude Code takes the `plugin.json` value and gives no warning. Running `claude plugin validate` exposes a disagreement between the two with this message:

```
Entry declares version "<a>" but <path>/plugin.json says "<b>"
```

Here `<a>` is the entry's value and `<b>` is the one Claude Code actually uses.